**Our teams use several languages. Does each of us have to write a cursor loop to list WIF issuers and rules with the Anthropic SDKs?**

No. For the Workload Identity Federation (WIF) service-account, issuer and rule lists in the Admin API, the SDKs fetch further pages on demand while you iterate. The construct depends on the language:

| Language | Iterate with |
| --- | --- |
| Python | `for` |
| TypeScript | `for await` |
| C# | `Paginate()` |
| Go | `ListAutoPaging()` |
| Java | `autoPager()` |
| PHP | `pagingEachItem()` |
| Ruby | `auto_paging_each` |
| Rust | `auto_pager()` |

The `ant` CLI fetches further pages too. In this Python loop, `limit=20` is the page size, and the loop continues past the first page:

```python
client = anthropic.Anthropic()

for issuer in client.organization.federation.issuers.list(limit=20):
    print(f"{issuer.id}: {issuer.name}")
```